**Where does the 10-minute figure come in when I make a plain, non-streaming Claude call through the Anthropic SDK?**

It is a check that the SDK performs. For non-streaming Messages API requests, meaning calls that wait for the whole response at once, the Anthropic SDK validates that the request is not expected to exceed a 10-minute timeout. The check concerns the expected duration of the request.

For work that may run longer, consider the streaming Messages API or the Message Batches API, and avoid a large `max_tokens` value without one of them. If you only want the finished result, streaming still fits: in the Python SDK, `client.messages.stream(...)` followed by `stream.get_final_message()` returns the complete `Message` object, identical to what a non-streaming call gives you.